**What can make `user.message` bounce?**

*I'm new to Claude Managed Agents and building the chat box for a session with async tools. Which rejections should the send button be ready for?*

Four cases to plan for in the beta, and the list isn't exhaustive:

- The session is at `requires_action` and the same request also holds a `user.interrupt` or `user.define_outcome` event: 400. Send the interrupt separately, and answer the calls before defining an outcome.
- The session reached its budget: 400. Raise or remove the budget.
- The credential is one that Anthropic issued to the agent's environment or limited to one session: 403 or 400. Send from your application.
- The workspace doesn't allow the session's inference geography: 400. Allow it again.